To get rid of "use of undefined type 'YUVRawDataI420'" in a Zoom Windows SDK project, the renderer delegate header needs the class's complete definition instead of only its forward declaration. In the sample header `YourRendererDelegate.h` from "Common Build Errors and Solutions", a guide in the Zoom plugin for Claude, `<windows.h>` is included first, then `<cstdint>`, then `<rawdata/rawdata_renderer_interface.h>`. After those three comes the line that supplies the definition:

```cpp
#include <zoom_sdk_raw_data_def.h>
```